A sponsor's project lead wants the option of checking results partway through a long trial but worries that her own team would learn which arm is ahead. Anthropic's clinical-trial-protocol skill, in the anthropics/healthcare repository, handles this in protocol Section 9.4.6 on planned interim analyses, which are looks at the data before the trial ends.

The skill has the protocol state three things up front. The purpose is efficacy, futility or safety monitoring. The timing is given as a percentage of enrollment, a number of months or a number of events. The number of looks is one, two or more. The analyses themselves are conducted by the DSMB (data and safety monitoring board), while the investigators and the sponsor stay blinded. The DSMB then recommends whether to continue, modify or terminate the trial.